The `cmek` field of the Claude API's beta Google-managed data controls is the customer-managed encryption key (CMEK) control for Claude on Google Cloud's Agent Platform. It describes the key in the end customer's Google Cloud KMS that is set for each region. The field takes one of two shapes: `BetaGoogleManagedCMEKDisabled` with `type: "disabled"`, which is off and has no keys, or `BetaGoogleManagedCMEKEnabled` with `type: "enabled"`, which is on and has a key for at least one region.